**One computer use agent, deployed on two clouds**

*We ship the same agent through Amazon Bedrock and Microsoft Foundry. It declares `computer_20251124` on Claude Opus 4.8. Will both deployments behave alike once we point them at Claude Fable 5.2?*

They won't. Amazon Bedrock is the only platform where Claude Fable 5.2 doesn't return a 400 error for `computer_20251124`, so your Microsoft Foundry requests will fail. Claude Opus 4.8 and Claude Opus 5 both accept that earlier tool, which is why the gap hasn't shown up for you yet. For the Foundry deployment, declare the computer use toolset, `computer_toolset_20260801`, in its place. Plan more than a rename, because the agent loop also has to be updated for the toolset.